The bike-shop chain's repair-estimate assistant, built on Claude, got a prompt edit meant to shorten its answers. The eval run came back cheaper with quality intact, yet output length had not moved. The developer wants to ship it anyway, since money is money.

An eval-driven cost-reduction search rejects this candidate. Of its three adoption gates, registered before round 1, two concern quality (held-out score within a named band of the current configuration) and cost (strictly cheaper beyond a registered margin). The third, the mechanism gate, requires that the saving arrive the way it was predicted. A cost win through the wrong mechanism is an unexplained confound, and it will not survive contact with production. Here the prediction was shorter outputs, the measurements show no such drop, and the current configuration stays in place.